**`listen_addr`, `tls.cert_file` and `tls.key_file` belong to the chart**

`listen_addr`, `tls.cert_file` and `tls.key_file` are proxy configuration fields that the Anthropic Helm chart for MCP tunnels always sets itself. Writing them under `gateway.config` in `values.yaml` has no effect. Other fields under `gateway.config.*` pass through to the proxy configuration file, and the ones commonly adjusted are `upstream.allowed_ips`, `log_level` and `upstream.tls`. The chart installs the tunnel stack on Kubernetes for Claude Platform, where MCP tunnels are in research preview.